A materials lab manager wants Claude to run simulations on the group's shared Linux server, but she worries that a stray script could overwrite a student's results. The fitting choice in Claude Science (beta) is remote control, the recommended way to connect a server or cluster.

Setup consists of running one command on the machine. Code then runs in a sandbox by default, meaning that the files and sites it can reach are limited, which helps keep the machine and its data safe. The other method, SSH, runs shell commands without a sandbox.

If the lab is on a Team or Enterprise plan, an admin needs to turn on remote control before she can use it. It isn't available to every organization yet, and HIPAA organizations can't use it.